**Q: A tool I run through Claude Code talks to a Unix socket. What lets it connect from inside the sandbox?**

Claude Code has a narrow option and a broad one for sandboxed Bash commands.

The narrow key is `sandbox.network.allowUnixSockets`, where you list the specific Unix socket paths that sandboxed commands can use. That list is for macOS.

The broad key is `sandbox.network.allowAllUnixSockets`, which lets sandboxed commands connect to every Unix socket rather than to a set of paths you name.

Both have the widest scope, so you can set them in user settings (`~/.claude/settings.json`), project settings (`.claude/settings.json`), local settings (`.claude/settings.local.json`), or your organization's managed settings.